**Q: My understanding is that the quality assurance part of Anthropic's clinical-trial-protocol skill expects written procedures from both the sponsor and the sites, plus audits. Correct?**

That's correct. Section 10.8 of the clinical-trial-protocol skill in the anthropics/healthcare repository calls for two sets of standard operating procedures (SOPs), and training on them is required. Sponsor SOPs cover all aspects of study conduct, such as monitoring, data management and safety reporting. Site SOPs cover site-specific procedures, such as informed consent, adverse event (AE) reporting and lab processing.

On audits, the sponsor's quality assurance (QA) department audits sites periodically, the FDA may inspect either routinely or for cause, and sites keep their study files inspection-ready.